Every time Deepak, an analyst at a logistics company, prepares a forecast with Claude, he exports figures from several business tools, tidies them up and pastes them into the chat. He would like Claude to reach those tools itself, but he wants to decide what it may touch.

Connectors fit this need. A connector links Claude to a tool so that Claude works directly with the system, which makes it more powerful in a forecasting task. The setup is per tool: Deepak adds one connector for each tool he wants Claude to use, so a forecast that draws on three tools needs three connectors. The permissions and access remain under his control. With the connectors added, he can go on to ask Claude to pull the latest actuals into his forecast model and run the scenarios.